An ID beginning with `cagt_` on a record from the Claude Enterprise Compliance API's remote session list identifies an agent as the session's owner. It appears in `agent_id`, while `user` stays `null`. A Claude Tag session triggered by a mention in Slack is one example. A person may still have set such a session in motion, though one is not always recorded, so Claude Tag sessions can show `null` for it. The field to check for that person is `started_by_user`.